**Q: I can't find a `Delete` method for federation issuers or federation rules in the Go client. Am I looking in the wrong place?**

You are probably in the right place: these services list `Archive` instead of `Delete`. In the Anthropic Go SDK, `client.Beta.Organization.Federation` has two beta sub-services:

- `client.Beta.Organization.Federation.Issuers`, which uses the path /v1/organizations/federation_issuers.
- `client.Beta.Organization.Federation.Rules`, which uses the path /v1/organizations/federation_rules.

Each one has the same five methods: `New`, `Get`, `Update`, `List` and `Archive`. The `Archive` methods send a POST to the resource's path followed by /archive. External keys work differently, since `client.Beta.Organization.ExternalKeys` does have a `Delete` method.